A developer behind a recipe-planning app charges each restaurant's Claude usage to the restaurant's own account. One morning a restaurant's requests come back with HTTP 403, and her reflex is to email a fresh approval link. That reflex often wastes the customer's time.

Her app uses linked billing, part of the Claude Platform OAuth beta on the Claude API, which bills a request to a customer's linked Claude organization. The code she sees, `user_profile_not_billable`, has four causes to check in this order:

1. The credential on the request.
2. Operator-only authentication being turned off, so that only a customer's own access token can bill them.
3. The customer's organization, which may be ineligible or have no billing set up.
4. Something only Anthropic can see.

Linking the same organization again can fix only cause 2, so she identifies the cause before asking the restaurant to relink.